**MCP tunnel server certificate: issuer and usage**

The server certificate is the one that the tunnel proxy presents during inner TLS in MCP tunnels on Claude Platform (research preview). When issued through your own PKI, it must be signed directly by a registered certificate authority (CA), with no intermediates. Its `AuthorityKeyIdentifier` extension must be present and match the CA's `SubjectKeyIdentifier`. If an `ExtendedKeyUsage` extension is present, it must include `serverAuth`.